**Q: I'd like a desktop ping when a worktree gets created. Can my Claude Code `WorktreeCreate` shell script print `terminalSequence` JSON like my other hooks do?**

Not from a command hook. For the `WorktreeCreate` event, Claude Code reads a command hook's stdout as the worktree path, so the script can't return JSON there. That rules out `terminalSequence`, the JSON field that asks Claude Code to emit a terminal escape sequence such as a notification.

An HTTP `WorktreeCreate` hook, which receives the event as a POST request, does return JSON and can include the field. The usual limits still hold: the sequence must be on the allowlist, and Claude Code writes it only in an interactive session while its interface is open, never with `-p` or in the Agent SDK.